Some Zoom integrations need stable system actions and AI-driven discovery together. For a user with both needs, Claude is told to prefer a hybrid of the Zoom REST API and Zoom MCP, written `rest-api + zoom-mcp`. The instruction comes from the guardrails of choose-zoom-approach, a skill in the partner-built Zoom plugin in Anthropic's knowledge-work-plugins repository that helps select a Zoom architecture.